**Compliance API response format (Claude for Government)**

The Claude for Government Compliance API responds with a JSON envelope holding `data` (the page of events), `has_more`, and the cursors `first_id` and `last_id`. Events carry fields such as `id`, `type`, `created_at`, `organization_id`, `organization_uuid` and `actor`. `created_at` has up to six decimal places of seconds, or none. Each event also has fields specific to its type, such as the role a user was changed to or the name of a created key. The event below is shortened.

```json
{
  "data": [
    {
      "id": "activity_01js0example000000000000",
      "type": "user.signed_in",
      "created_at": "2026-07-01T14:22:09.412Z"
    }
  ],
  "has_more": true,
  "first_id": "<opaque cursor>",
  "last_id": "<opaque cursor>"
}
```